Dmitri set up his first agent by naming a model in one line of JSON. His team lead now wants control over how much the model reasons, where inference runs and how quickly output arrives. Create Agent (`POST /v1/agents`), the beta Managed Agents endpoint of the Claude API, covers both cases through its `model` parameter.

The short form is a model string:

```json
{"name": "research-aide", "model": "claude-opus-5-5"}
```

The long form is a `model_config` object. Its `id` names the model and is required, while `effort`, `inference_geo` and `speed` are optional:

```json
{
  "name": "research-aide",
  "model": {"id": "claude-opus-5-5", "effort": "high", "speed": "standard"}
}
```

Dmitri switches to the object and adds only the fields he needs. Either form travels with `managed-agents-2026-04-01` in the `anthropic-beta` header.